# Decision guide: `CLAUDECODE` or `CLAUDE_CODE_CHILD_SESSION` for a plugin hint

A CLI whose plugin is in an official Anthropic marketplace such as `claude-plugins-official` can write a `<claude-code-hint />` tag to stderr, which asks Claude Code to offer the user that plugin. Two environment variables can tell the CLI that Claude Code started it.

| | `CLAUDECODE` | `CLAUDE_CODE_CHILD_SESSION` |
| :- | :- | :- |
| Claude Code versions | All | v2.1.172 and later |
| Set to `1` in Bash tool, PowerShell tool and hook commands | Yes | Yes |
| Set in IDE extensions' integrated terminals | Yes | Only in subprocesses Claude Code itself starts |

**Pick `CLAUDECODE` for the widest reach.** Every version of Claude Code sets it. The cost is a false positive: IDE extensions set it in their integrated terminals too, so a person who types the command there will get the tag as well. In Python the check looks like this, with `example-cli` replaced by the plugin's official-marketplace name:

```python
import os, sys

if os.environ.get("CLAUDECODE"):
    print(
        '<claude-code-hint v="1" type="plugin" value="example-cli@claude-plugins-official" />',
        file=sys.stderr,
    )
```

**Pick `CLAUDE_CODE_CHILD_SESSION` when you can require v2.1.172 or later.** Only processes that Claude Code launches carry it, so it separates Claude's commands from a person's own.

Neither variable guarantees that a prompt follows. The install prompt is shown only in interactive terminal sessions. Hook commands carry the variables, yet a tag in hook output is stripped with no prompt, and the same happens in `claude -p` runs and subagent runs.